# Exercises: why does the API reject these `fallbacks` values?

Server-side fallback is a Claude API beta in which the `fallbacks` field tells the API where to retry a refused request. Each request below fails with a 400 `invalid_request_error`, the status that errors on this field share. Predict the message, then read the answer. Uppercase names stand for model IDs.

**1.** Beta `server-side-fallback-2026-07-01`:

```json
{"fallbacks": "on"}
```

*Answer:* `fallbacks: Input should be a valid array`. The only string that the field accepts is `"default"`; anything else must be a list of entries.

**2.** Beta `server-side-fallback-2026-06-01`:

```json
{"fallbacks": "default"}
```

*Answer:* The message is again `fallbacks: Input should be a valid array`, this time because of the beta. Move to `server-side-fallback-2026-07-01`, or keep the older beta and supply a list.

**3.** Four different permitted models:

```json
{"fallbacks": [{"model": "A"}, {"model": "B"}, {"model": "C"}, {"model": "D"}]}
```

*Answer:* `fallbacks: List should have at most 3 items after validation, not {count}`. Trim the list to three entries or fewer.

**4.** One permitted model, used twice with different limits:

```json
{"fallbacks": [{"model": "A", "max_tokens": 1024}, {"model": "A", "max_tokens": 2048}]}
```

*Answer:* Both entries resolve to one model, which gives this error. Delete either entry.

```text
`fallbacks[{index}].model` '{entry}' duplicates an earlier entry in the fallback chain.
```

**5.** A list of fallback models on a request to Claude Haiku 5.5.

*Answer:* Claude Haiku 5.5 has no fallback models, so no list works. Take `fallbacks` out and handle the retry in your client.

```text
'{model}' does not support the `fallbacks` parameter.
```